**How context grows while Claude works in Claude Code**

Context usage climbs during a Claude Code task from more than the user's messages. In an illustrative session, reading `src/api/auth.ts` adds 2,400 tokens, and a rule named `api-conventions.md` adds 380 without being requested, because path-scoped rules load automatically with matching files. After Claude edits `auth.ts`, 120 tokens of Prettier output enter context. That output comes from a PostToolUse hook, which fires after each edit. Real counts vary from these example figures.